**Q: I figured the video helper in the Zoom Video SDK would hand me everyone else's video once I grabbed it. Is that how it works?**

No. In the Zoom Video SDK, helpers control your own application's streams and actions. The Video SDK Linux guide in the Zoom plugin for Claude calls this its key insight: "Helpers control YOUR streams/actions. To receive others' data, you subscribe to their pipes/canvas." So the video helper starts and stops your own video, while a remote participant's video comes from subscribing to that user's pipe:

```cpp
// Your video
video_sdk_obj->getVideoHelper()->startVideo();

// Someone else's video
IZoomVideoSDKRawDataPipe* pipe = user->GetVideoPipe();
pipe->subscribe(ZoomVideoSDKResolution_720P, videoDelegate);
```

Here `user` is an `IZoomVideoSDKUser*` obtained from the `onUserJoin` callback, and `videoDelegate` is the object that receives the frames.